The `/ip-legal:customize` skill in the ip-legal plugin of Anthropic's claude-for-legal repository shows the user a customizable map of their IP practice profile. It has eleven groups:

1. Company / who you are
2. IP practice profile
3. Risk posture
4. People
5. Portfolio
6. Brand protection
7. Enforcement posture
8. Clearance and FTO (freedom to operate)
9. OSS review (open source)
10. Workflow
11. Integrations

Each group appears with a one-line summary of its current value.